**`ZoomSDKInterop` and the C# startup sequence**

`ZoomSDKInterop` is the object that the C# layer of a Zoom Video SDK WinForms app creates first, and creating it also creates the C++/CLI wrapper `ZoomSDKManager`. In the Zoom plugin's guide, the app next subscribes to events, calls `Initialize()`, calls `JoinSession(...)`, and finally calls `StartVideo()` to start the camera and preview. The first three steps look like this:

```csharp
_zoomSDK = new ZoomSDKInterop();

// Subscribe to events
_zoomSDK.SessionJoined += OnSessionJoined;
_zoomSDK.PreviewVideoReceived += OnPreviewVideo;
_zoomSDK.RemoteVideoReceived += OnRemoteVideo;

_zoomSDK.Initialize();
```